**Any way for a Claude Managed Agents agent on Amazon Bedrock to search the web? And once MCP tools are hooked up, is the gateway's auth the only gate?**

Web search is available through MCP. On Amazon Bedrock, agents get their MCP tools from Amazon Bedrock AgentCore Gateway, and those tools include AWS's Web Search Tool, which AWS describes on its "Add tools and skills" page. The agent toolset's own web search and web fetch are not available there, and naming either in the toolset's `configs` returns a 400 error.

The gateway isn't the only gate. Two things control access to these tools: the IAM role that the session runs as and the gateway's own authorization. Claude Managed Agents on Amazon Bedrock is in beta.